`metadata` on a Claude Managed Agents (beta) CreateAgent body holds at most 16 key-value pairs, with keys of up to 64 characters and values of up to 512. The other text fields have their own limits:

- `name` is required and must be 1-256 characters.
- `description` is optional and allows up to 2048 characters.
- `system`, the system prompt, is optional and allows up to 100,000 characters.

An empty `name` falls outside its range, since the minimum is one character.